The recommended commit offered by `/claude-api build-eval`, labelled "Commit the eval (Recommended)", puts four things under version control:

- the runner, which runs the Claude app against each input
- the input examples
- the grader, which scores each output
- the `.claude/hillclimb/<flow>/` directory, without its `traces/` subdirectory

Its commit message names the flow that was evaluated and states the baseline score.